Kwame is a site reliability engineer at a delivery startup. His team has an OpenTelemetry setup, and he wants to add it to the company's Claude organization. He also needs to see what earlier engineers set up for two particular workspaces.

The beta Claude API manages this through telemetry destinations, with one path for creating and listing them:

```
POST /v1/organizations/telemetry_destinations
GET  /v1/organizations/telemetry_destinations
```

Create a Telemetry Destination, the `POST`, registers an OpenTelemetry destination for the organization. List Telemetry Destinations, the `GET`, returns the organization's destinations newest first, and it can optionally return only those that cover given workspaces. Kwame begins with the narrowed list to learn which destinations already cover his two workspaces. He then registers his own, and the newest-first order makes it easy to find in a later listing.